A sports statistics chatbot gets a text table that Claude's code execution tool created. Its current workaround saves the file to a temporary folder, opens it again and deletes it, all to paste the table into a chat reply. The Anthropic Python SDK can skip the disk. The object returned by the Claude Files API call `client.files.download(file_id)` offers `read()` for bytes and `text()` for text.

```python
import anthropic

client = anthropic.Anthropic()

file_content = client.files.download("file_011CNha8iCJcU1wXNR6q4V8w")
table = file_content.text()
```

For bytes, use `file_content.read()` in place of `file_content.text()`. Both are methods, so the parentheses are required. Only files created by the code execution tool or skills can be downloaded, which rules out your own uploads. `client.files` requires SDK 0.124.0 or later and no beta header, and the Files API is unavailable on Amazon Bedrock and Google Vertex AI.